**Delete File with curl on the direct Claude API**

Delete File is called on the direct Claude API at `api.anthropic.com` with this curl command:

```bash
curl https://api.anthropic.com/v1/files/$FILE_ID \
    -X DELETE \
    -H 'anthropic-version: 2026-10-21' \
    -H "Authorization: Bearer $ANTHROPIC_API_KEY"
```

`$FILE_ID` is a shell variable holding the ID of the file to delete, and `-X DELETE` sets the HTTP method. The `anthropic-version` header is set to `2026-10-21`. The API key in `$ANTHROPIC_API_KEY` is sent as a bearer token in the `Authorization` header.